**Q: We were planning to treat any tool flagged read-only as safe and skip our security checks for it. That's what the annotations in the Python Agent SDK are for, right?**

No. In the Claude Agent SDK for Python, `ToolAnnotations` carries behavioral hints about a tool, and clients shouldn't rely on those hints for security decisions. A flag such as `readOnlyHint=True` describes the tool to clients, so don't use it as grounds for skipping a check.

You attach the hints through the `annotations` argument of `tool()`, the decorator that defines MCP (Model Context Protocol) tools:

```python
from claude_agent_sdk import tool, ToolAnnotations


@tool("add", "Add two numbers", {"a": float, "b": float},
      annotations=ToolAnnotations(readOnlyHint=True))
async def add(args):
    return {"content": [{"type": "text", "text": f"Sum: {args['a'] + args['b']}"}]}
```

Every field of `ToolAnnotations` is optional, so you can set just the ones that describe your tool.